An instruction typed at the start of a long Claude Code session can disappear later on. As the conversation nears the auto-compact window, Claude Code automatically replaces it with a summary, and while requests and key code snippets are kept, early detailed instructions may be lost. This process is compaction. Writing persistent rules into CLAUDE.md, rather than only in chat, is the remedy.